# Decision guide: propose an MCP working group or an interest group?

The Model Context Protocol (MCP) project has two kinds of community group. A working group builds a solution and makes binding decisions within its scope. An interest group discusses a problem and produces non-binding output by rough consensus.

**Do many people already recognize the problem, and does it need several contributors working in coordination?** That is the condition under which MCP forms a working group.

**Can you name a clear deliverable today?** Then you are free to propose a working group straight away. Taking the topic through an interest group beforehand is useful, yet nothing requires it.

**Is the problem still being framed?** An interest group fits better. Go to the MCP Discord at discord.gg/modelcontextprotocol, open `#wg-ig-group-creation`, and complete the creation template there. A Core Maintainer will review what you submit. Choosing an interest group does not avoid sponsorship: the group and its Facilitators (the people who lead it) need the same sponsorship as a working group and its Leads.

**How much reporting can the group carry?** Working groups post an update every quarter. Interest groups carry no reporting requirement, although they should make sure that their charter and member list stay current.

**How long should the group last?** A working group runs until its deliverables are complete. An interest group is ongoing while its topic is relevant, which is not a guarantee of permanence: Core Maintainers or Lead Maintainers may retire one that has stopped being active or is no longer needed.